**Replying when Claude asks for a search**

Kenji gave Claude a tool that searches his software company's documentation. When Claude calls it, his code runs the search and prepares a reply. He planned to begin that reply with a friendly line, "Found 3 articles," followed by the articles.

That line has to go. In the Claude API, the app answers Claude's tool call with a `tool_result`, the block that carries a tool's output. For search results, it contains one `search_result` block for each document found, and it can't contain anything else, such as text.

The sequence is: Claude calls the tool, Kenji's app searches, the app adds another user message whose `tool_result` holds the three `search_result` blocks, and the app sends the conversation to Claude. Each block has its `source`, `title` and `content`, plus `"citations": {"enabled": True}` in Python so that Claude can cite it.